When Claude Code can't safely determine how long to keep session transcripts and other application data, it pauses its retention cleanup sweep. The OpenTelemetry record for that run carries no counts and explains the pause in `skip_reason`, an attribute that is absent from every other outcome. A sweep that goes ahead reports its counts instead. The attribute that separates the two cases is `result` on `claude_code.retention_sweep` (Claude Code v2.1.227 or later): `"skipped"` for the pause and `"complete"` for a sweep that ran.